After decoding an Idira Secure Workload Access JWT-SVID for a Workload Identity Federation exchange with the Claude API, look for `https://api.anthropic.com` in the audience claim, `aud`; if it is absent, request the token again with the Anthropic audience. Your registered issuer URL belongs in `iss`, and the SPIFFE ID that the federation rule matches belongs in `sub`. Subtracting `iat` from `exp` should give at most `3600` seconds, except where the issuer's maximum lifetime was raised.